Action items, decisions and places where the user was mentioned can be pulled out of connected company tools into one skimmable summary, with the activity arranged by topic. For today's events across all sources the flag is `--daily`; for a week's rollup organized by project or topic it is `--weekly`. Both flags go with the digest command of Enterprise Search, a plugin in Anthropic's knowledge-work-plugins repository:

```
/enterprise-search:digest --weekly
```